A freelancer builds a wedding-seating planner under her own organization's API key, then deploys it with the client's key. Calls that worked yesterday now return 400, complaining about a header that she has not touched:

```
Unexpected value(s) `<value>` for the `anthropic-beta` header.
```

In the real response, `<value>` is the value she sent. The wording looks like a typo report, but the Claude API returns this same 400 `invalid_request_error` message in two cases: the `anthropic-beta` value does not exist, or it exists and is not enabled for the caller's organization. The text alone cannot tell them apart.

Both possibilities need a check. She first compares the spelling of the value, and since it is unchanged and worked under her key, the likely cause is that the client's organization is not enabled for it. An unenabled beta value is a 400, not a 403, and retrying does not help.